To show how a bond portfolio is composed, the partner-built LSEG Financial Analytics Plugin has Claude break it down by sector, by rating, by maturity bucket and by currency. Before building those breakdowns, Claude is told to look up every holding's issuer, country, sector, security type, ratings, coupon type and call features. The lookup runs bond by bond through the `yieldbook_bond_reference` tool, in the reference data step of the `/review-fi-portfolio` command.